A stream that appears to report the wrong model is explained by timing. On the Claude API with server-side fallback (in beta), the switch from a refusing model to another one can come after streaming has begun, by which time `message_start` has announced the model that the request asked for. To learn which model actually answered, find the final `fallback` block in the stream and take its `to.model` value.